A 400 error comes back when a textbook publisher's developer saves an agent. The change was small: she wanted bulk chapter checks done only by the house-style agent the editors had approved, so she turned off the option for making up new helpers.

That option, in Claude Managed Agents (beta), is `workflows.inline_agents` in the `multiagent_20261001` block. It defaults to `{"type": "enabled"}`, which lets a workflow (the agent-written program that runs many agents in phases) define its own agents. Setting it to `{"type": "disabled"}` stops that, and `workflows.predefined_agents` then needs at least one agent or the request is a 400. Her list was empty. The fix is to list the house-style agent:

```python
"workflows": {
    "type": "enabled",
    "inline_agents": {"type": "disabled"},
    "predefined_agents": [...],  # at least one agent, up to 20
}
```

On Amazon Bedrock, only the `coordinator` type is accepted.